**Q: My MCP tool already returns `structuredContent`, so I can skip the text content and put an `outputSchema` on every tool, correct?**

No on both counts, according to the quality checklist in the mcp-builder skill's Node/TypeScript SDK v2 guide (anthropics/skills). A tool result that includes `structuredContent`, the structured data field of the result, should also include that same data serialized as JSON text. And `outputSchema` belongs only on tools that always return JSON, so a tool that sometimes returns another format should not declare one.

The same checklist covers failed calls too. Error messages from a tool should do two things: say what went wrong, and say how to recover.